**Thinking blocks and the thinking display in Claude Sonnet 5.6**

Thinking blocks are the parts of a response that carry the model's thinking, and Messages API code migrating to Claude Sonnet 5.6 has to handle them regardless of the starting model. Thinking is always on for Claude Sonnet 5.6, even in requests that don't ask for it. The thinking display is a separate, conditional step: set it if your application shows thinking text or shows the text between tool calls.